**8192-character vault refresh tokens and multi-workspace credentials in PHP**

The length limit for a Managed Agents vault refresh token was raised to 8192 characters on 2026-09-04. Usage reports gained Claude Tag category and user breakdowns that day as well. For credentials that span multiple workspaces, a request option named `workspace_id` was introduced. The Anthropic PHP SDK delivered these three changes in version 0.47.0.